A Claude Tag Bundle can open an outside service to Claude in Slack by four routes, and the service's authentication picks the route. A Bundle credential suits a service that takes an API key, a password or a private key; Claude Enterprise organizations can add these with the beta Claude Tag API. A connector, added to the Bundle in claude.ai, is for other methods such as an OAuth sign-in or a client secret. Allowing the host is enough when the service needs no credential. GitHub has its own route, which is adding repositories to the Bundle.